A batch of Messages requests sent through the Claude API's beta `POST /v1/messages/batches` endpoint finishes processing when each of its requests has succeeded, errored, been canceled, or expired. Success is therefore not required of every request for the batch to end. The time of that finish is reported as an RFC 3339 datetime in the Message Batch's `ended_at` field, which stays null while processing continues.